**I set `allowed_domains` on the agent toolset. Does that also stop `curl` inside my self-hosted Claude Managed Agents sandbox from reaching other sites?**

It doesn't, because two separate paths are involved. The `web_search` and `web_fetch` tools run on Anthropic's servers, and they are governed by the agent toolset settings (`enabled`, `allowed_domains`, `blocked_domains`) together with the organization's web settings on the Console's Capabilities page. A `curl` command issued through `bash` runs in your container and leaves through your network. That outbound traffic has no default restriction: it can reach whatever your VPC or firewall allows, and narrowing it is your job. To control both paths, configure the toolset and Capabilities settings for the server-side web tools, and write egress rules for the sandbox itself.